# Choosing how to share a Claude Code artifact

A Claude Code artifact is a live page published from a session to claude.ai, available on Pro, Max, Ultra, Team, and Enterprise plans. A new one starts private, whether it came from your session or from a cloud scheduled task. Sharing begins in the browser: open the artifact and use the **Share** control in the page header.

| Audience | Method | Conditions |
| :- | :- | :- |
| Named colleagues, or the whole organization | Grant access to specific people or to everyone in the organization | Team and Enterprise plans. Viewers sign in to claude.ai as members of your organization. |
| People who use a shared folder | Move the artifact to a folder you own or are an editor of | Team and Enterprise plans. Move it from the Artifacts page at claude.ai/artifacts, available if you can use claude.ai chat. |
| Anyone on the internet | Share a public link | No claude.ai sign-in is required. On Team and Enterprise plans, an Owner controls public sharing. |

The folder option grants more than viewing. Everyone with access to the folder can open the artifact, and the folder's owner and editors can change it.

Attribution also varies by audience. Signed-in viewers from your organization see your name in the title menu of an artifact shared within the organization, and in the page header of a public one. Anyone else who opens a public link sees your username only if you've added the artifact to your Claude profile. Without that step, they see `Content is user-generated and unverified.` in place of your name.